`bedrock_entrypoint.py`, a root-level script in the archived riv2025-long-horizon-coding-agent-demo repository, depends on three internal modules. It takes `GitManager` and `GitHubConfig` from `src/git_manager.py`, `GitHubIssueManager` from `src/github_integration.py`, and `MetricsPublisher` from `src/cloudwatch_metrics.py`. According to the onboarding guide's dependency map, the first two modules have no internal dependencies. `src/git_manager.py` needs only the Python standard library and boto3, while `src/github_integration.py` needs only PyGithub and the standard library.